**Troubleshooting a competitive teardown in Claude Cowork**

**The Product Management plugin is not available.**
This can happen when an admin manages plugins and has not yet made it available. The teardown does not depend on the plugin. Skip it and send a plain prompt, replacing Acme and Northwind with your competitors:

```
Build a competitive teardown of Acme and Northwind against us. Browse their product, docs, changelog, pricing page, and recent reviews, and produce a feature and positioning matrix. Call out where we clearly win, where we're exposed, and everything they shipped last quarter that we haven't answered.
```

**Your own column of the matrix reads like marketing copy.**
Check what the column was based on. A public website reflects marketing's claims. Direct Claude to internal sources, with wording such as "our docs and Figma," and the column will describe what your team has actually built and designed.

**The draft does not look or sound like your team's documents.**
Give Claude a model to follow. Place an example you like in the working folder, the folder on your machine that Claude reads from and writes the matrix and gap brief to. Claude matches the structure and voice of that example.

**You cannot tell which parts of the draft need checking.**
Add this instruction to the prompt:

```
flag anything you're not confident about
```

The flags show where to begin when you review the draft.